A `/goal` condition in Claude Code, the statement that a model checks after every turn, holds up across many turns when it has three parts. It usually names one measurable end state, such as a test result, a build exit code, a file count or an empty queue. It states a check for how Claude should prove that state, such as "`npm test` exits 0" or "`git status` is clean". It also lists constraints that matter, meaning anything that must not change on the way, such as "no other test file is modified".